A publishing company bought a ready-made AI agent and had it running within days, but it could not work with the in-house system editors used to track manuscripts. The engineering head wondered whether to scrap it and build everything from scratch.

Anthropic's 2026 State of AI Agents Report describes this trade-off in explaining why hybrid development, at 47% of organizations, was the most common approach. Off-the-shelf agents get teams running quickly but often lack the customization needed for specific workflows or proprietary systems. Fully custom builds offer control and differentiation but require significant engineering investment. The report says most organizations find value in the middle: they use pre-built agents where those work well and spend development resources only where customization creates meaningful advantage.